Static least-privilege roles per agent function are the Foundation-tier form of privilege scoping in Anthropic's guide "Zero Trust for AI agents". Privilege scoping governs when permissions apply and how long they last. At this tier, role boundaries are defined during agent deployment, permissions are reviewed and certified periodically, and unused permissions are removed during those reviews. The guide notes that this level aligns closely with role-based access control (RBAC).